**Questions developers ask before adding web access to a Claude API request**

*Do I have to write the search or download code myself?*
No. Web search lets Claude search the web, and web fetch lets it retrieve the content of a page. Both are server-side tools, meaning they run on Anthropic's infrastructure. Your part is to include the definitions, and Claude then takes care of the queries, the fetching and the processing of results.

*What does a definition contain?*
A type and a name are enough:

```json
{
  "tools": [
    { "type": "web_search_20260318", "name": "web_search" },
    { "type": "web_fetch_20260318", "name": "web_fetch" }
  ]
}
```

*Is there a switch for dynamic filtering?*
There is none to flip. Dynamic filtering, in which Claude runs code to trim search results before they enter the context window, is part of `web_search_20260209`, `web_fetch_20260209` and later versions. On Claude 4.6 and later models, Fable and Mythos included, it activates by itself. It needs no beta header and no separate `code_execution` entry in `tools`.

*Can I get web search without that filtering?*
Yes. The earlier version, `web_search_20250305`, remains available and has no dynamic filtering.

*How do I avoid a cached copy of a page?*
Web fetch has a cache, and `use_cache: false` bypasses it. The option is accepted by `web_fetch_20260309` and later, so `web_fetch_20260318` qualifies. Reserve it for two situations: the user has asked for fresh content, or the page changes quickly.